A travel-itinerary company runs services in several languages, and its Python job shares a machine with other AWS tooling. The developer would rather state the region for Claude in code than change a machine-wide variable.

Claude Platform on AWS accepts either approach. A client can take its region from the `AWS_REGION` environment variable, or the region can be passed when the client is created. In the Python SDK the argument is `aws_region`:

```python
from anthropic import AnthropicAWS

client = AnthropicAWS(aws_region="us-west-2")
```

The other SDKs spell the option differently. TypeScript and PHP use `awsRegion`, Go uses `AWSRegion`, Java and Rust call `.region()`, and C# sets `AwsClientOptions.AwsRegion`. All AWS commercial regions are supported. Since a workspace is bound to a single region, the developer supplies the region of the workspace she is calling.